**Sign-in fails right after registering the app**

Kwame, the sole sysadmin at a nonprofit, registered a GitHub OAuth app for the local GitHub connector built into Claude Desktop on third-party inference, yet staff can't sign in. He had skipped one setting: **Enable Device Flow**. Sign-in fails without it.

The full procedure starts in the GitHub organization at **Settings → Developer settings → OAuth Apps → New OAuth App**:

1. Give **Application name** and **Homepage URL** values that users will recognize on the authorization screen.
2. Fill **Authorization callback URL** with any valid URL. GitHub requires the field, though the device flow uses no redirect.
3. Once the app is registered, select **Enable Device Flow** on its settings page and save.
4. Note the **Client ID** for the connector entry's `clientId`.

Kwame should not create a client secret. The device flow doesn't use one, and Claude Desktop never asks for it.